**Q: How do I get the Zoom Meeting SDK for Web working with Zoom for Government?**

There are two routes, according to the `zoom-meeting-sdk-web` skill in the partner-built Zoom plugin (anthropics/knowledge-work-plugins repository). One is to install the npm package built specifically for Zoom for Government (ZFG). The skill's example pins `@zoom/meetingsdk` to a version with a `-zfg` suffix:

```json
{
  "dependencies": {
    "@zoom/meetingsdk": "3.11.2-zfg"
  }
}
```

The other route is to configure the ZFG endpoints manually. In that case you pass `webEndpoint: 'www.zoomgov.com'` at initialization and load the SDK's libraries from `source.zoomgov.com`. The exact calls differ between the SDK's two integration options, the full-page Client View and the embeddable Component View.